What is the worst a single lookup can cost? The owner of a vintage-car parts finder needs that answer, because average spend says little about one runaway browsing session. Anthropic's 10-problem BrowseComp comparison gives a view of the tail. Claude Fable 5 working alone was right in 68 of 70 runs, but its most expensive run cost $84 USD and was also wrong. An orchestrator setup, in which Claude Fable 5 delegated to one Claude Sonnet 5 worker, peaked at $42 USD across 50 runs, within a measurement band of about 20%. The problems had been chosen so that every delegated run was right, so the test doesn't show that delegation is more accurate. The owner can trial both designs on routine lookups, log the maximum cost per run, and keep a workspace spend limit as the backstop.